Marta runs a small catering business and has been experimenting with charts of her monthly orders. Some drafts are messy, and she worries that her business partner can already see them. She also doesn't know how to show him the one she finished.

She built these in Claude Data, the Claude feature (on Pro, Max, Ultra, Team, and Enterprise plans) that turns questions about connected data into dashboards, data stories, short videos, and written summaries. Anything a person makes there begins private to its creator, so her partner sees none of the drafts unless she shares them.

For the finished dashboard, Marta goes to the **Artifacts** tab, where everything she creates is saved, opens it, and clicks "Share." The other drafts stay private to her.